**Q: The user approved an MCP skill, and it has another `SKILL.md` in a subfolder. Is that one covered too?**

It isn't. Under SEP-2640, the MCP Skills Extension (created 2026-04-23, Final), approval is granted per skill, so approving one skill leaves any skills nested inside it unapproved. Activating a nested `SKILL.md` requires fresh, explicit consent from the user. The same holds for permissions: a nested skill's `allowed-tools` field, which lists tools for use while a skill runs, has no effect unless that nested skill is activated under its own approval. If a host silently promoted a file from an approved skill into an active skill, a server could bring in new instructions and permission requests under an earlier approval.